**Sensitivity label blocking and people outside the tenant**

Sensitivity label blocking in Claude's Microsoft 365 connector applies to everyone who uses the connector with a work or school account from the connected Microsoft Entra tenant. It doesn't reach people outside that tenant. Someone who connects with another tenant's account, or with a personal Microsoft account, has none of the organization's Microsoft Purview labels blocked, and this holds even for a file the organization shared with that person. The feature is in beta for Enterprise plans.